**The agent halted, but the migration may not have**

A team moves customer records between databases with a Claude Managed Agents agent that keeps answering questions during the copy. Midway through, the budget halts the agent. The developer is about to mark the migration as cancelled and start it again.

That would be premature. The session has async tools, the beta feature on select models enabled with `async_tools` set to `{"type": "enabled"}` at creation, where tools are called from short scripts run on Anthropic's servers. A "stop" halts the agent and usually leaves its scripts open. The budget, a refusal and many errors each cause a stop.

A script stays open until the server ends it, or until its code has completed and every call it made has a result. The copy call may therefore still lack a result, and the developer checks on it before launching a second migration.